**Worked examples: agent first pass, human review at Cyera**

Anthropic's case study of the cybersecurity company Cyera says its Claude workflows share a shape: an agent takes the repetitive first pass, and a person reviews before anything ships. Four workflows show what that first pass contained.

**Example 1: an inbound vendor NDA.**
1. A vendor's non-disclosure agreement (NDA) arrives.
2. The legal team's Claude Cowork plugin, launched on day one with 20 playbooks, assesses it against Cyera's positions, looking at whether terms overstep or run too weak.
3. The plugin drafts response bullets, which a lawyer reviews and sends.

**Example 2: Slack direct messages.**
1. A triage workflow run by VP of AI Steve Klementowski reads his Slack messages and checks whether he has replied.
2. It researches his calendar, Google Drive, Notion, past call recordings and Snowflake.
3. He sends the drafted responses with a click, saving up to 30 minutes per run.

**Example 3: outdated policy material.**
1. Cyera's privacy and GRC (governance, risk and compliance) analyst publishes something new.
2. His agent scans everything he has ever posted in the domain and flags what newer policies have invalidated.
3. It opens tickets assigned to him. This cleanup went from maybe monthly to weekly.

**Example 4: sales outreach.**
1. Business development representatives (BDRs) build targeted prospect lists for upcoming events and webinar follow-ups.
2. They draft with a skill built from the top performers.
3. The intros, said to "memorialize the best work from the best BDRs," reach Gmail in minutes instead of hours.